The `approval-gates.md` file of Claude for Manufacturing says generic continuation is not a supplier selection. Its examples are "go ahead," "use your judgement" and "pick the cheapest," said before the supplier comparison was shown. Silence is not a selection either. In the `supplier-quote-request` skill, an event is never closed because a supplier went quiet, and no supplier is treated as having declined for that reason.